Volunteers will try a school-fundraising platform's new joining flow on staging, so the developer is writing a checklist of screens they should see. For connector sign-up with Claude (signing in with Claude is in beta), tested through a custom connector with `&idp_hint=claude` added to the authorization URL, the order is:

1. Your **Continue with Claude** page, if you built this optional one-button page. Click its button.
2. Sign-in with the test Claude account.
3. Claude's approval page. Approve the request.
4. Your sign-up steps, if you have them.
5. Your permission screen, where the tester allows access.
6. A return to Claude with the connector connected.

Two more lines belong on the checklist. Testers confirm that your privacy policy and terms appeared before the account was created, and they remove the custom connector when finished.